**Q: Is it true Firecrawl got from a bug screenshot to a merged fix in under 20 minutes with Claude Tag?**

It is, according to Anthropic's Firecrawl case study. On September 15, cofounder Eric Ciarla posted a screenshot in the #ai-engineers Slack channel that showed divider lines spilling into Firecrawl's navigation, and he tagged @Claude. Claude, working through Claude Tag, Anthropic's agent for team channels, traced the problem to four settings cards. It had a pull request up 9 minutes 30 seconds later, with 127 unit tests passing.

Ciarla then reviewed the change and merged it less than 18 minutes after he had posted the screenshot.